Helen is the only operations person at a small publishing startup. She is writing her first Terraform files for the company's Anthropic account and needs to say which organization they apply to. She also wants everything to land in one particular workspace.

In the Anthropic Terraform provider, both settings go in the `provider "anthropic"` block. The `organization_id` argument names the organization to manage. To find the value, Helen runs `ant auth status`, a command of the `ant` CLI that shows the organization's ID. The `workspace_id` argument is optional, and setting it also pins the workspace that the resources live in.

```terraform
provider "anthropic" {
  organization_id = "00000000-0000-0000-0000-000000000000"
  workspace_id    = "wrkspc_00000000000000000000000"
}
```

Both values above are placeholders, which she replaces with her own IDs. If she doesn't want to pin a workspace, she leaves out the `workspace_id` line.